# Lab exercise: a block dispatcher for Inference hooks in Python

**Goal.** Write a function that produces one log line per content block in a frame, the JSON request that Anthropic sends to an Inference hooks AI security server. Inference hooks are limited to Claude Enterprise organizations.

**Background.** `messages` is an array of entries with a `role` (`user` or `assistant`) and a `content` array. The `type` field tells blocks apart. Following the public Messages API content model, tool results are filed under the `user` role, so dispatch on `type` rather than on role.

**Solution.**

```python
def describe(block):
    kind = block["type"]
    if kind == "text":
        return f"text, {len(block['text'])} chars"
    if kind == "tool_use":
        info = block.get("tool_info")  # tool call frames only
        return f"call {block.get('id')} to {block.get('tool_name')}, info={info}"
    if kind == "tool_result":
        return f"result for {block.get('tool_use_id')}, error={block['is_error']}"
    if kind == "attachment":
        return f"file {block.get('file_name')} ({block.get('media_type')})"
    return f"unrecognized block: {kind}"
```

**Discussion.**

1. Why `.get("tool_info")`? That object, which identifies who runs or provides the tool, exists only on tool call frames. Elsewhere the key is left out rather than set to `null`. A `tool_use` block also has `input`, the model's arguments, and its `id` is what the result references.
2. What else does an attachment offer? `size_bytes` gives the original file's size, and `text` gives extracted document text, an audio transcript or link metadata when available. Raw bytes never appear in a prompt frame.
3. Why does the last line return instead of raising? New block types are forward-compatible additions that promise only `type`. The server may examine other fields it finds, but it must not reject the request for the unknown type.